Halfway through pulling the business logic out of a very large pension system, Gareth's run stopped. Many agents had already finished their share, and he does not want that work repeated.

He is using Anthropic's Code Modernization plugin on a Claude Code build that has the Workflow tool, and on such builds the plugin's large runs are resumable. A stopped run resumes in the same session with its run ID. Agents that had finished replay from the journal, so Gareth stays in the session where the run began and resumes it using that ID.

The step he ran, `extract-rules`, has two further behaviors on these builds that matter for a system this size. It shards the job by module, and it asks before a big run. Older Claude Code builds without the Workflow tool fall back to plain subagents automatically.